Picture a scheduled job that reports a Claude Console organization's token usage from a machine with no identity provider. Or picture a reporting tool whose only authentication option is a key. Both cases call for a credential that can be kept as a stored secret and that is owned by the organization instead of being tied to an individual. In the Claude Console, that credential is the Console Admin API key.